The `checkout` field (`Checkout` in C# and Go) on a `github_repository` session resource in Claude Managed Agents (beta) sets the branch or commit that is checked out. Skills discovered under the repository's `.claude/skills` directory follow that checked-out state. When the resource sets no `checkout`, the skills come from the repository's default branch.